`@anthropic-ai/google-cloud-sdk` is Anthropic's TypeScript package for Claude Models on Google Cloud (Anthropic managed). That offering is the first-party Claude API, served through Google Cloud. The package exposes the full Anthropic API surface, so code calls methods such as `client.messages.create` on its `AnthropicGoogleCloud` client. Requests are authenticated with a Google bearer token, which the client sends in the `Authorization` header.